Scores at a sailing club's regatta are computed by an agent from a handicap table that must not shift during the event. The developer already removed the agent's shell access, yet the table on disk changed again. The culprit was her own file-tidying tool, served from the same container.

She had done half the job. The table is in a Claude Managed Agents (beta) memory store attached with `read_only` access, which in a self-hosted sandbox blocks uploads and makes the worker's `write` and `edit` tools refuse that directory. It leaves other local writers alone.

Preventing local changes as well takes two steps:

1. Disable the `bash` tool for that agent.
2. Give the agent no custom tools or MCP servers that write to the sandbox's filesystem.

Tools served from the sandbox run with the worker's permissions, so the tidying tool has to go.